**Google's permission review screen for Claude for Google Workspace**

Before Claude for Google Workspace (the beta sidebar for Docs, Sheets, and Slides) opens, Google may show a screen asking you to review permissions. Cancelling that screen means Claude doesn't open. If your admin installed Claude for you and has already granted these permissions, you shouldn't see the screen at all.